Sandboxes can end up with their former network access after self-hosted Claude Managed Agents is rolled back to an old release. This happens when a change made after the upgrade isn't repeated in the pre-upgrade configuration files that the rollback uses. The change in question is turning on the egress gateway: if it was switched on after the upgrade, switch it on in the old files as well.